Mei is writing web filter rules for a factory's engineering laptops. Engineers will have Claude work on Linux servers and one Mac over SSH, and she wonders who needs to fetch software from the internet.

For SSH remote sessions in Claude Desktop, access to `downloads.claude.ai` depends on the installer. With the regular installer, devices must reach the address. The host downloads the Claude Code engine from it when it can. Otherwise, the device downloads the engine and uploads it to the host.

With the offline installer, devices don't need the address for Linux x64 and arm64 hosts, but they still need it for other hosts. Mei's laptops that connect to the Mac therefore need `downloads.claude.ai` allowed with either installer.